**Q: Am I right that the Sentry token used by sessions in the Sentry autofix quickstart is tied to whoever approved the login?**

You are. In the Sentry autofix quickstart (anthropics/claude-quickstarts), the Anthropic vault presents every MCP credential with the same header, whether its type is `mcp_oauth` or `static_bearer`:

```
Authorization: Bearer <token>
```

Neither credential type has a field for choosing another scheme. On Sentry's hosted MCP server, `Bearer` means a token minted by that server's own OAuth flow. Such a token is bound to the user who approved it and inherits that person's standing in the organization: their SSO link, 2FA and membership.